Pages from `api.example.com` go missing when a Claude web tool is limited to `docs.example.com`, and so do pages from `example.com` itself, because naming a specific subdomain confines results to it. Reaching for `*.example.com` doesn't help, as the Claude API treats that form as invalid. The plain parent name `example.com` brings in the subdomains with no extra syntax, so that is the entry to put in the tool's `allowed_domains` filter.